Priya runs a small consultancy and loses track of meeting invitations that arrive between client emails. She wants a script that looks at every new message without her opening the inbox. The email agent demo in the anthropics/claude-agent-sdk-demos repository handles this with listeners, which are TypeScript files that export a `config` object and an async `handler` function that runs when an event fires. Its Meeting Request Extractor example lives at `agent/custom_scripts/listeners/meeting-extractor.ts` and starts with this configuration:

```typescript
import type { ListenerConfig, Email, ListenerContext } from "../types";

export const config: ListenerConfig = {
  id: "meeting_extractor",
  name: "Meeting Request Extractor",
  description: "Extracts meeting details from emails and creates calendar events",
  enabled: true,
  event: "email_received"
};
```

The `email_received` event means a new email has arrived, and `enabled: true` marks the listener as active, so the handler runs on each incoming message. The description mentions calendar events, but the example handler only notifies, labels and stars.